The recommended prompt for a design system drift review in Claude Cowork asks Claude for a location, a severity and a fix for each mismatch, and tells it to ignore compliant work. It is run with a working folder that contains the screenshots, pull request (PR) diffs, tokens file and component inventory:

```text
Review the shipped screens and open PRs in this folder against our design system. For each one, list every place it drifts from our tokens, components, spacing, or interaction patterns, rate the severity, and suggest the system-compliant fix. Skip anything that already matches.
```